"Verify twice" and "be maximally thorough" are two system-prompt instructions of a kind common in prompts written for Claude Opus 4.8 and Claude Sonnet 4.6. On Claude Opus 5 they drove up spend. Anthropic's support-desk evaluation, a set of 44 tickets with deterministic grading, added each one separately to a clean prompt. Removing "verify twice" reduced the cost per ticket on Claude Opus 5 by a third, and removing "be maximally thorough" reduced it by almost as much.